# Briefing for Incoming Students: Reading Your Handoff Memos

This briefing is for students joining a clinic that uses Claude for Law School Clinics, the `legal-clinic` plugin in Anthropic's claude-for-legal repository.

**How the memos reach you.** At the start of the semester, your cohort runs `/legal-clinic:ramp`. For each case assigned to you, `/ramp` surfaces the handoff memo, a document produced at the end of the previous semester that describes the case you are inheriting.

**What you will find inside.** A memo covers eight things:

1. A summary of the case, giving its facts, practice area and current posture.
2. The name of the outgoing student and, if relevant, the relationship that student built with the client.
3. Deadlines that are still pending.
4. Open issues and decisions that have yet to be made.
5. The history of communications.
6. Documents drafted or filed so far, given as pointers to the case files.
7. What you, as the incoming student, need to know or do first.
8. Flags the professor has raised for you, if there are any.

**Where two of those items come from.** The pending deadlines are pulled from `deadlines.yaml`. The communications history is pulled from the case's log at `client-comms/[case-id]/log.md`, where `[case-id]` stands for the case's identifier.

**How to treat the memo.** Every output of the plugin is a draft for student analysis and attorney review. The plugin scaffolds the work, you reason through it, and a supervising attorney reviews it.